**Budget limits in a multiagent system**

When spending matters in a system where one model hands work to several other agents, put a cap on delegation. That advice holds even though the coordination itself is sound with Claude Opus 5. Under this model, subagent teams seldom overwrite one another's work, and arrangements that pair a writing agent with a verifying agent are effective.